To have a token name the token endpoint as its audience, an admin connecting an authorization server to Claude Tag enters no issuer at all. The alternative is to supply the issuer identifier the server uses, which has to be on the token endpoint's host. Both choices are made in one place under **Federated agent access**: the **Issuer URL** field of the **Connect an authorization server** dialog, cleared for the first case and filled for the second.